`managed-agents-2026-04-01` remains the beta header in use when a memory store is attached to a Claude Managed Agents session. Attachment counts as a session call, so the separate header for memory store calls, `agent-memory-2026-07-22`, is not the one that applies. A memory store is a public beta collection of text documents kept across sessions. This Python call attaches one:

```python
session = client.beta.sessions.create(
    agent=agent.id,
    environment_id=environment.id,
    resources=[
        {
            "type": "memory_store",
            "memory_store_id": store.id,
        }
    ],
)
```